"We'll get the difference credited once the paperwork is through," says the product manager of a catalog-translation tool, who wants to start a large job tonight on Claude Platform on AWS, the Claude API platform billed through AWS Marketplace. The company has negotiated pricing in the form of a private offer, but hasn't accepted it yet.

No credit will come. Discounts begin when the private offer is accepted and cannot be applied retroactively, so tonight's job would get none.

The right sequence depends on the starting point. A customer with an existing Amazon Bedrock private offer should contact its Anthropic or AWS account representative before signing up, so that the discount applies from the first request. A customer moving from an existing Anthropic organization with a private offer should complete sign-up in the AWS Console before the offer is accepted. In both cases the large job waits until after acceptance.